**Measuring Claude API spend from an application's own usage logs**

Every Claude API response carries a `usage` object with token counts. An application that logs `response.usage` for each request already holds the data needed for a cost profile, and reading that data costs nothing in API spend. Three quantities that would otherwise be guesses become measurements: the prompt cache hit rate, the split between input and output tokens, and the spend on thinking tokens. The sample to collect is one representative day of logs.

Two fields sharpen the picture when a response includes them. The first, `usage.output_tokens_details.thinking_tokens`, meters thinking spend directly. The second, `usage.iterations`, matters for requests that run a server-side step such as compaction. The tokens consumed by that step are itemized there, so the analysis should sum the iterations. Reading only the top-level counts is not enough for those requests.

Some applications have never recorded usage. In that case the profile is estimated from the code that builds the requests, and the work goes ahead on that estimate. Adding the logging goes on the list of changes as a free win, the term for a change that does not lower output quality, as opposed to a tradeoff that exchanges cost for intelligence.

The logs also set how savings may be reported. A savings ceiling is the most that one cost lever, such as caching or batching, could save. With app-side `usage` logs as the evidence, each ceiling is stated as a percentage of the current bill. Dollars appear only in parentheses, in the form "(~ $Y at your reported $X/mo)", because the percentage is the claim and the dollar amount is the team's own arithmetic.